**Three applied Claude Managed Agents cookbooks compared**

The example bank of the launch-your-agent skill, collected on 2026-06-14, calls three Anthropic cookbooks "applied" because they come closest to a founder's real agent on Claude Managed Agents. They belong to a set of Python notebooks in the `managed_agents/` folder of the anthropics/claude-cookbooks repository, also rendered on platform.claude.com/cookbook. According to the bank, the set includes example data, a `utilities.py` file with helpers such as `stream_until_end_turn`, and five integration subfolders: slack/, sentry/, linear/, cma-mcp/ and self_hosted_sandboxes/.

| Cookbook | Starts from | What happens | Primitives shown |
|---|---|---|---|
| data_analyst_agent | A CSV | A narrative HTML report with charts is produced using pandas and plotly | Environment `packages`, file mounting, streaming, artifact retrieval |
| slack_data_bot | An @mention carrying a CSV | The analyst runs inside a Slack bot, and replies continue the session | Sessions as conversations, one's own app as the interface, resuming sessions |
| sre_incident_responder | A pager alert | The agent investigates, opens a pull request, pauses for human approval, then merges | Webhook event-triggered sessions, custom tools, human-in-the-loop gating, Skills |

The first two are closely related, since slack_data_bot takes the analyst and wraps it in a chat surface. The bank recommends data_analyst_agent for any "analyze my data and report" agent and slack_data_bot for founders productizing an agent inside chat.

The third differs in how it begins and where it stops. An event delivered by webhook triggers the session, and the merge waits for a person. That makes sre_incident_responder the bank's reference for ops and on-call agents, and for any "act, then wait for approval" flow.